Thuztra is a plugin listed in the Claude marketplace. Its listing describes it as teaching Claude Code to work with the Thuztra desktop app. The listing names four things the plugin covers: checking data, scanning for look-ahead, backtesting Python strategies through Thuztra, and reading the app's curve-fit verdict honestly. The backtests themselves run through the Thuztra app, with the plugin supplying Claude Code the instructions for using it.